For a crossword-clue generator hosted on AWS, a developer picks Claude Opus 5.6 and copies the client setup from a colleague's Rust project. The copied line imports from `anthropic::platforms::bedrock_mantle`, and the developer assumes that one Amazon client covers every Claude model.

The Claude API Rust SDK (in beta) actually has two modules for Amazon Bedrock: `bedrock_mantle` and `bedrock`. The model determines which one applies. A model served only on `bedrock-runtime` requires the `bedrock` module, and Claude Opus 5.6 is such a model, so the copied `bedrock_mantle` setup is the wrong starting point for the clue generator.

The fix is to build the client from the `bedrock` module under `anthropic::platforms`, following the setup in the crate's `src/platforms/<module>/mod.rs`. Begin with that module's `Client::from_env()` or `ClientBuilder::from_env()`, which find the default AWS credentials; `Client::builder()` doesn't search for them.